**Q: What do I actually walk away with after a diagnostic learning chat with Claude?**

Claude Opus 5.5 can produce three artifacts out of one such conversation, in which it first questions you to find where your understanding of a concept fails. The first is an interactive lesson designed around the misconception it found. The second is a workbook that applies the concept to your own data, which requires attaching a CSV or XLSX export. The third is a concept map that links the idea forward to related topics. You can request all three in your opening message, alongside a description of the concept and the parts of it you already understand.